**I'm nervous about letting an agent loose on my repo. How does the cookbook's vulnerability agent avoid changing or running anything?**

It is given only tools that look at files. The find agent in the Claude Cookbook vulnerability detection notebook, built on the Python Claude Agent SDK, sets two options:

```python
ClaudeAgentOptions(
    allowed_tools=["Read", "Grep", "Glob"],
    disallowed_tools=["Bash"],
)
```

`Read`, `Grep` and `Glob` are Claude Code's built-in file tools, and they are all the agent needs to explore the source and reason about memory-safety bugs. `Bash`, `Write` and `Edit` are withheld, which keeps the agent read-only. The trade-off is that it cannot compile the target to confirm a crash. A production version would add `Bash` for that, inside a locked-down container.